Connecting Claude to OneLogin for single sign-on begins with a new application named "Claude" in the OneLogin Admin portal, whether the organization is on a Team plan, on an Enterprise plan, or is a Console organization with a parent organization. The menu path is Applications → Applications → Add App. There the admin types "SAML Custom Connector" as the search term, and the entry to choose is "SAML Custom Connector (Advanced)". Entering the name and clicking "Save" completes the step.